**Checking a tool call before an Agent SDK agent runs it**

An agent built on the Claude Agent SDK requests tools, and the SDK executes them. Checking the inputs of a request, or stopping a dangerous command, has to happen ahead of execution to have any effect. The SDK offers a hook, meaning a callback tied to one point in the agent loop, for exactly that moment between the request and the run. That hook is `PreToolUse`, and the Python and TypeScript SDKs both support it.